**Tool reference: the Reco connector for Claude**

Reco's MCP server connects Claude directly to a customer's Reco tenant, the customer's own environment in Reco. The Claude marketplace presents the connector under the line "SaaS & AI security context for AI-native investigations" and names 24 tools for it. Of these, 23 begin with `list_`; the one exception is `get_threat_alert`. Sorted by subject, the names fall into three groups.

| Group | Count | Tools |
|---|---|---|
| Threats and events | 6 | `list_events`, `list_threat_alerts`, `get_threat_alert`, `list_threat_detection_policies`, `list_exclusions`, `list_audit_logs` |
| Posture | 5 | `list_posture_issues`, `list_posture_checks`, `list_posture_entities`, `list_posture_issues_comments`, `list_posture_score_history` |
| Identities, apps and assets | 13 | `list_identities`, `list_accounts`, `list_groups`, `list_apps`, `list_app_instances`, `list_apps_comments`, `list_saas_to_saas`, `list_ai_agents`, `list_integrations`, `list_devices`, `list_files`, `list_ip_addresses`, `list_external_business_units` |

Several names are close enough to confuse. The threat alert tools differ in both prefix and number: `list_threat_alerts` is plural, while `get_threat_alert` is singular. Two tools end in `_comments`, one in the posture group (`list_posture_issues_comments`) and one among the app tools (`list_apps_comments`). Three names begin with `list_app`, and they are separate tools: `list_apps`, `list_app_instances` and `list_apps_comments`. Every tool in the posture group shares the prefix `list_posture_`, which makes that group the easiest to recognize by name.